**Q: I've done plenty of hand-editing of Word XML. What tooling does the docx skill in claude-agent-sdk-demos give Claude for changing an existing file, and can it drop to a lower level?**

Edits to an existing Word document go through the Document library, a Python library for manipulating OOXML, the XML format inside .docx files. According to the skill, the library automatically handles infrastructure setup and provides methods for document manipulation. It works at two levels. High-level methods cover common operations, and for complex scenarios Claude can access the underlying DOM, the document's tree of XML elements, directly through the library. The library's API is described in the skill's `ooxml.md` file, which Claude must read in full before editing.